**Two jobs left to the hill-climb loop when latency is the goal**

Eval hill-climbing is the cycle of running a fixed eval on a Claude-powered app, reading failures, changing something and running again. In latency optimization it keeps two uses. One is its saved state, the on-disk record that survives interruptions and shows what was tried. The other is climbing changes to prompt text, which starts only after a separate latency search has fixed the model and the `effort` setting. Picking the model and effort is the search's job.